**The `account-intelligence/` breakout**

`account-intelligence/` belongs to the breakouts of Anthropic's Agent SDK workshop (`anthropics/agent-sdk-workshop`), where each participant picks a use case and builds an agent from pre-built tools and sub-agents. This breakout's use case has two parts: pre-renewal account review and churn risk detection. It suits people who work in sales ops, revenue or account management.